Anthropic's computer use reference implementation lives at `github.com/anthropics/claude-quickstarts/tree/main/computer-use-demo`. It packages all of the components needed to have Claude use a computer, and its purpose is to help developers get started with the computer use tool, which lets Claude take screenshots and operate a mouse and keyboard. Using it is optional. A developer whose requirements differ can build a custom environment for computer use that suits those needs.